**Checking a plugin marketplace without connecting it**

To learn whether a plugin marketplace would synchronize into claude.ai, without having it connected or stored, a developer picks one of two beta Claude API endpoints according to the form the marketplace takes. When it sits in a public GitHub repository, the call is:

```
POST /v1/organizations/plugin_marketplaces/validate_repository
```

When it is uploaded as a `.zip` of the marketplace directory, the call is:

```
POST /v1/organizations/plugin_marketplaces/validate_archive
```

Their names are Validate Plugin Marketplace Repository and Validate Plugin Marketplace Archive, respectively.